Priya's team runs a shell check on tool calls when they work in the Claude Code CLI. She is now building a nightly maintenance agent with the Claude Agent SDK for Python and has started rewriting the same check as a Python function, which leaves two copies to keep in step.

A filesystem hook removes the duplicate. Filesystem hooks are defined in `settings.json`, they are the same hooks configured for interactive Claude Code sessions, and they are the best choice for sharing hooks between CLI and SDK sessions. The SDK loads them when the setting sources include the relevant source, so `"project"` picks up `.claude/settings.json`:

```python
from claude_agent_sdk import ClaudeAgentOptions

options = ClaudeAgentOptions(
    setting_sources=["project"],  # Loads hooks from .claude/settings.json
)
```

Omitting the option also reads user, project, and local settings, as the CLI does. Passing an empty list disables those three sources.